**Q: What kinds of checks can vouch-adversary in the Vouch plugin apply to claims, and what does it return?**

vouch-adversary takes a list of claim objects and verifies them against one or more verification modes. The four modes are `source`, `contradiction`, `cross_reference` and `temporal`. What comes back is the same claim list, now with verdicts, `confidence_delta` and quotes attached. Within the Vouch plugin, which is listed in the Claude marketplace, vouch-run can optionally call vouch-adversary on Claim objects while executing a pipeline, and vouch-verify runs the adversary standalone.